**Stopping repeated permission prompts on a trusted website**

Approving every action on the same website can be replaced with a standing grant that lets Claude in Chrome (paid plans) carry out many actions there without asking for each one. The risk is that Claude may act in ways you didn't intend across that website, so reserve the grant for sites that have your complete trust. File downloads, potentially sensitive input, and authorizations continue to need explicit approval. On the permission prompt, this option reads "Always allow actions on this site."